**`anthropic-beta` and `anthropic-version` values for Get Environment**

The `anthropic-beta` and `anthropic-version` headers carry identical values in every example request for the Claude API's beta Get Environment endpoint:

```bash
-H 'anthropic-version: 2026-10-21' \
-H 'anthropic-beta: managed-agents-2026-04-01' \
```

This pair appears in the curl call to the direct Anthropic API, in the call to Claude Platform on AWS, and in the call to Google Cloud (Anthropic managed). The endpoint lists both headers as optional, yet all three examples include them.